**Monitoring spec: watching prompt-cache health while tuning Claude API costs**

*Why monitor.* Prompt caching on the Claude API rarely announces its failures. The dominant failure mode is silent invalidation: cached content stops being read and cost climbs. When this follows a change of model or effort, the increase resembles model behavior, and a team may blame the new configuration for a regression that the broken cache caused.

*What to check.* Three conditions make up the quick health check:

| Condition | Where to look |
|---|---|
| Cache breakpoints are set | The request |
| The cached prefix has no dynamic content | The content ahead of the breakpoint |
| `cache_read_input_tokens` is nonzero | The response |

*When to check.* A single pass at setup is insufficient. Trigger the check after every model decision and every effort decision, including each step of a model × effort walk (the part of an eval-driven cost search that compares pairings of model and effort level). Two scoping facts justify this frequency. The cache is per-model, and on the Messages API the top-level effort setting shapes the rendered prompt. Either kind of change can therefore turn a working cache into a broken one.

*Baseline.* The people reading the results need to know how a healthy cache loop appears in the usage fields. Without that reference, a drop in reads is hard to recognize.

*Response to a drop.* When cache reads fall, the assigned task is to hunt down the specific invalidator, meaning the particular change that broke the cache. Cost figures gathered while the cache was unhealthy are not accurate and should be held back from any comparison of models or effort levels.